# Meeting prep in Claude for Outlook

Meeting prep in Claude for Outlook produces a one-page brief for the user's next event. Claude pulls in the last thread with each attendee along with any attached documents, so the user arrives knowing the open items and what each person last said. "Prep me for my 2pm" is one prompt that requests it. Claude for Outlook is an add-in for the Outlook inbox and calendar, generally available on Pro, Max, Team, and Enterprise plans and through third-party platforms, and not available on the Free plan.